**Q: How do I know setup finished in the clinical-trial-protocol skill, and what comes next?**

At the end of initialization, the clinical-trial-protocol skill in Anthropic's anthropics/healthcare repository tells Claude to display a confirmation message:

```
✓ Intervention metadata initialized: [Intervention Name]
✓ Intervention Type: [Device/Drug]
✓ Metadata saved to: waypoints/intervention_metadata.json

Ready to begin clinical protocol development.

Next Steps:
  1. Run Step 1: Research Similar Protocols
  2. Or run the full orchestrated workflow (main clinical-trial-protocol)

To proceed with protocol development, invoke the full orchestrator.
```

The message confirms three things: the name of the intervention, whether it is a device or a drug, and the path where the metadata was saved. It then offers two ways forward. You can run Step 1, Research Similar Protocols, or you can run the full orchestrated workflow of the main clinical-trial-protocol skill.